The `platform` claim appears only in workload authorization grants, which makes it a substitute for the `typ` check that Keycloak doesn't perform for self-hosted Claude Managed Agents. A realm requires it through two objects. A client profile contains a `jwt-claim-enforcer` executor that limits `platform` to `managed_agents`. A client policy applies that profile, and its `identity-provider-alias` condition lists the identity provider added for the deployment.